`CLAUDE_CODE_TASK_LIST_ID` is an environment variable that lets several Claude Code sessions share one task list, which is Claude's to-do checklist for multi-step work. Setting it makes Claude Code use a named directory in `~/.claude/tasks/`:

```
CLAUDE_CODE_TASK_LIST_ID=my-project claude
```

The task list fills only in sessions that have the task-tracking tools.